Last week, indie app developer Kwame changed his Claude plan, partly so that he could pick up Claude Code sessions from his phone. Today Claude Code answers with "Remote Control isn't enabled for this account".

The message means Claude Code checked whether Remote Control is available for the signed-in account and the check came back off. The usual cause matches Kwame's story: cached entitlements that are out of date after a plan change. Signing out and back in refreshes them:

```bash
claude auth logout
claude auth login
```

He should also update Claude Code if he is on an old version. Remote Control is offered on Pro, Max, Ultra, Team, and Enterprise plans, and on Team and Enterprise an Owner must first enable the Remote Control toggle in Claude Code admin settings.